The Revolut X plugin for Claude, listed in the Claude marketplace and made by Revolut LTD., contains five account and order tools. One covers balances, `get_balances`. The other four concern orders: `get_active_orders`, `get_historical_orders`, `get_order_fills` and `get_order_by_id`. Checking balances and viewing orders are both activities that the plugin's description names.